Where do a default permission policy and a setting for one specific tool go when an agent is built in Java on Claude Managed Agents (beta)? Both belong to the agent toolset object. Defaults are supplied through `.defaultConfig(...)`, and each per-tool setting takes its own `.addConfig(...)` call. The class that offers these methods on its builder is `BetaManagedAgentsAgentToolset20260401Params`, and the built object is handed to `AgentCreateParams.builder().addTool(...)`.

```java
var toolset = BetaManagedAgentsAgentToolset20260401Params.builder()
    .defaultConfig(BetaManagedAgentsAgentToolsetDefaultConfigParams.builder()
        .permissionPolicy(BetaManagedAgentsAutoPolicy.builder().build()) // SDK 2.63.0+
        .build())
    .addConfig(BetaManagedAgentsWebSearchToolConfigParams.builder().enabled(false).build())
    .addConfig(BetaManagedAgentsWebFetchToolConfigParams.builder().enabled(false).build())
    .build();
```